**Repeatedly truncated tool calls in a Managed Agents session**

A model response can request one tool call and then hit the model's output or context limit before it finishes writing the call. Claude Managed Agents (beta, Claude API) limits how many consecutive responses may end this way. When a turn stops at that limit, the cut-off calls have not been executed, not even one of them. The stop appears as a `session.error` event whose error type is `tool_use_limit_reached_error`, the same type used for the separate limit on tool-use rounds.